A sales trainer uses Claude for throwaway role-play drills, then deletes each conversation by hand so that they don't clutter his history or turn up in search. His company runs Claude Desktop on 3P.

Incognito chats fit this habit, because they stay out of the user's history, memory, and search. An administrator allows them with the managed-configuration key `incognitoChatsEnabled` ("Allow incognito chats", a boolean, since version 20.10192.0), which is off unless set to `true`.

```json
{ "incognitoChatsEnabled": true }
```

Both sides should know who sees what. The organization's model provider still gets what any chat sends, incognito or not. The organization's telemetry collector gets nothing of incognito chats, and a chat on the user's computer leaves the organization no record.